Server-to-Server OAuth is the authentication method that the Zoom plugin for Claude's Zoom Mail reference shows for the Zoom Mail REST API. The app POSTs to `https://zoom.us/oauth/token` with a Basic `Authorization` header holding base64-encoded `clientId:clientSecret`, the content type `application/x-www-form-urlencoded` and the body `grant_type=client_credentials`. The `access_token` that comes back is valid for 1 hour.

```javascript
async function getAccessToken() {
  const response = await fetch('https://zoom.us/oauth/token', {
    method: 'POST',
    headers: {
      'Authorization': 'Basic ' + btoa(`${clientId}:${clientSecret}`),
      'Content-Type': 'application/x-www-form-urlencoded'
    },
    body: 'grant_type=client_credentials'
  });
  
  const data = await response.json();
  return data.access_token;  // Valid for 1 hour
}
```